A map widget on a ride-sharing company's test site sometimes renders blank. Screenshots show the empty box but not the cause, so engineers have been pasting developer-tools output into the conversation by hand.

Two diagnostic members of Claude's browser use tool (`browser_toolset_20260801`) supply that information. Both are disabled by default:

```json
{
  "type": "browser_toolset_20260801",
  "configs": {
    "read_console": { "enabled": true },
    "read_network": { "enabled": true }
  }
}
```

`read_console` returns the tab's console entries, meaning log, warning, and error lines. `read_network` returns the tab's network requests with method, URL, status, MIME type, and timing. Each gives one line per entry and covers only what accumulated since the last read, so a second call shows new activity. Both take an optional `tab_id` that defaults to the active tab. Your application's executor collects the entries from the browser it runs.